**Trimming an outcome event without breaking it**

A team that wants shorter outcome events in the beta Claude Managed Agents API can drop the iteration limit but cannot drop the grading criteria. With no limit given, the platform uses 3 iterations; a team that needs more can ask for up to 20 and no higher. The limit lives in `max_iterations` and the criteria live in `rubric`, both fields of the `user.define_outcome` event. This trimmed version keeps `rubric` and relies on the default of 3:

```json
{
  "type": "user.define_outcome",
  "description": "Draft a quarterly sales summary",
  "rubric": { "type": "file", "file_id": "file_01..." }
}
```